Can a platform avoid running the eligibility check and setting the eligibility mark under Enterprise Frontier Safeguards (EFS)? On Claude Platform it can, provided that it holds the key and bucket and replies No when the question about its end users is posed. Both steps drop out in that case, because a single user profile covers the entire application. This is the whole-application path, and it comes with a limit: the platform must not use the profile with any other key or bucket.